Midway through a dinner shift, the kitchen runs out of two dishes, and the allowed values in a restaurant ordering bot's `add_item` tool are suddenly wrong. The bot runs on Claude Opus 5.5 through the Claude API, and the developer wants to keep the tool's name.

With beta header `inline-tools-2026-09-15`, a mid-conversation tool change can carry a whole new definition. The bot appends this Python message, with the full updated definition of `add_item` in place of the dots:

```python
{"role": "system", "content": [
    {"type": "tool_addition", "tool": {"type": "tool_definition", "definition": {...}}},
]}
```

From there on it replaces the earlier definition of that name, while `tools[]` stays as first sent. The header is also offered on Claude Platform on AWS, Claude Models on Google Cloud (Anthropic managed) and Microsoft Foundry. During the beta, the computer use and browser use tools can't be defined this way; declare them in `tools` and add them by reference.